**Why did going through Amazon Bedrock matter for Smartsheet's Claude rollout? I assumed it was only a hosting detail.**

For Smartsheet it was a governance matter. Ravi Soin, the company's Chief Information & Security Officer, said in Anthropic's Smartsheet case study that model performance was only part of the decision to deploy AI company-wide. The other question was "whether we could govern it the way we govern everything else." In his words, "Routing through Amazon Bedrock meant Claude inherited our existing controls: auditability, data residency, and the access policy as code our enterprise customers already rely on." Soin credited those three inherited controls with making a company-wide rollout something Smartsheet could stand behind. The work management company deployed Claude in early 2026 for customers, engineers and all employees.